A travel agency's planning agent starts a group fare quote that takes minutes on a supplier's system. The application tells Claude that the quote is under way and expects it to pause. Claude calls the hotel search tool instead, and the developer's loop has no branch for that.

This is one of the expected responses with async tools on the Claude Messages API. After a `tool_result` with `status: "running"`, Claude calls the declared `wait` tool when it has nothing else to do or say. If it has other work, it calls other tools instead.

The application answers the hotel search as usual. It keeps tracking the fare quote, and once the quote finishes, its result goes in the next message that the application sends, as another `tool_result` block for the original call.